**The overlap strategy**

Overlap is an addition to size-based chunking, the RAG (Retrieval Augmented Generation) method that divides a document into pieces of roughly equal length. With overlap, each chunk includes some characters from its neighboring chunks, which supplies extra context and keeps important information from being lost at chunk boundaries. The Claude Academy course "Claude with Amazon Bedrock" points out that this creates some duplication, and judges the trade-off usually worth it for the improved context each chunk receives.